One dropdown decides which encryption task you are doing in the Claude Console on Claude Platform on AWS. Pick **Organization** when the **Encryption keys** section for adding an AWS KMS key isn't visible. Pick a workspace to reach **Encryption key** and attach a key to it, a step that is irreversible. The dropdown sits at the top of the Data retention page, which handles adding and attaching for CMEK (customer-managed encryption keys).